Seeing who registered for a Zoom event, or who attended one of its sessions, involves the List registrants API and the List session attendees API of Zoom Events. In `classic-scopes.md`, the reference kept by the Zoom plugin in anthropics/knowledge-work-plugins, both calls sit under the classic OAuth scope `zoom_events_registrants:read` and also under its `:admin` form, `zoom_events_registrants:read:admin`.